The founder of a tutoring service plans to put everything her agent learns about every student, plus the full curriculum guide, into one enormous notes file. Before building it, she checks how much will fit.

Claude Managed Agents memory stores, which hold text documents across sessions, have three limits: each memory can be at most 100 kB (about 25k tokens), a store holds at most 10,000 memories, and a session can use at most 8 stores. A single file larger than 100 kB would not fit in one memory.

The cma-primitives.md inventory in Anthropic's launch-your-agent repository recommends many small focused files and multiple scoped stores, such as per-user stores and a shared read-only reference store. For her service, that means a store for each student and one shared read-only store for the curriculum, with no session attaching more than 8.